**Six areas of work compared: where TRY uses Claude Enterprise**

Anthropic's case study reports that TRY, a Norwegian advertising and marketing group, implemented over 50 use cases for Claude Enterprise across its creative, strategy and technical teams. The applications fall into six areas, compared below. RFP stands for request for proposal, and UX for user experience.

| Area | How TRY uses Claude |
|---|---|
| Creative strategy and development | "Strategic AI sparring partner" for client strategy development; creative brief enhancement; concept testing and refinement; market and competitive analysis |
| Content development | Content strategy; multi-channel content adaptation; media analysis and trend identification; tone of voice generation and consistency |
| Project management and client service | Meeting summaries and action item tracking; extracting key insights from complex client documents; translating technical information into clear client communications; automating routine client communications |
| Proposal development and new business | Proposal writing assistance; RFP response optimization; competitive differentiation strategy; budget justification and presentation |
| Digital and technical applications | Code debugging and optimization; technical documentation; UX writing and digital content; data analysis and visualization narratives |
| Knowledge management | Internal knowledge libraries; training material; process documentation and improvement; research synthesis and sharing |

Most of these areas touch work done for or with clients, from strategy and content to communications and bids. Knowledge management points inward, toward TRY's own libraries, training and processes. Proposal work has its own headline figure in the case study, which states that TRY's proposal development became 40% faster with Claude Enterprise and that this improved its competitiveness.